**A cleanup job aimed at the wrong target**

To cut input tokens, an engineer writes a filter that removes expired one-turn reminders from Claude API transcripts. The saving is zero, because those entries already render nothing and cost no input tokens. The harm is real on models with preserved thinking (Claude Fable 5.2 and Claude Haiku 5.5 among them): later reasoning is verified against a record that includes the removed entries. The filter should skip cleared system messages of this form, from beta `mid-conversation-system-clear-at-2026-08-21`, leaving every byte intact:

```json
{"role": "system", "clear_at": "next_user_message", "content": "..."}
```